**Checking that Claude Code loaded `CLAUDE.md`**

After creating `CLAUDE.md`, the instruction file that Claude Code loads into each session, a developer may want proof that it was read in. The evidence is the filename appearing under the **Memory files** heading. Two conditions apply to the check: the session should be new, and Remote Control should be off. With those met, the command that displays the list is:

```text
/context all
```